**Q: We've used Claude Managed Agents for a while and are adding multiagent orchestration. When is plain subagent delegation the right pick over a workflow?**

Two situations point to subagents, where the agent delegates tasks itself and reads each report.

The first is follow-up. If the agent should go back to a helper after it reports, use subagents, since their threads stay available until you archive them. A dynamic workflow, the background program that runs many agents, doesn't allow this: the agent can't message a run's threads.

The second is specialists. Delegate to subagents when the agent needs specialist agents that you list, each with its own system prompt and tools.

Most other work that needs several agents suits dynamic workflows. Multiagent orchestration as a whole is in beta.